**by_asset inventory rules in tres-erp-rule-suggestions**

`by_asset` is one of two cost basis modes handled by tres-erp-rule-suggestions, a skill in the TRES Finance plugin for Claude Code that builds ERP accounting rules for crypto organizations. In this mode, inventory rules use `asset_class` as the primary condition, and no wallet conditions are needed. Each significant asset class gets one rule:

```
asset_class=Ether → inventory_account=<ETH account>
```

Low-volume assets are covered by the DEFAULT rule, the catch-all fallback, which sets `inventory_account=<generic account>`.